**I've used plenty of e-signature integrations and I like to see the exact surface before adding one. Which tools does the DocuSeal plugin give Claude?**

The DocuSeal plugin's listing in the Claude marketplace names five tools:

- `search_templates`
- `create_template`
- `send_documents`
- `search_documents`
- `load_template`

Three of the five names refer to templates: `search_templates`, `create_template` and `load_template`. The remaining two, `send_documents` and `search_documents`, refer to documents. Alongside these tool names, the listing describes what the DocuSeal plugin does: searching existing templates by name, creating signable forms from uploaded PDFs, emailing documents to multiple signers, and searching signed or pending submissions.